When a write is cut off partway or happens more than once, an Amazon S3 bucket used for customer-owned storage in the Enterprise Frontier Safeguards (EFS) beta can be left with encrypted objects that Anthropic has stopped tracking. The monthly cleanup searches for these leftovers without any guarantee of removing them, so some may stay. Such objects appear under the `media/` prefix.